Passing work from one person to another gets simpler at an investment firm when an agent is able to carry a task across several steps. That applies whether the colleagues sit on the same team or on different ones. This is a claim of "The AI investment firm," Anthropic's guide, which makes it while describing how leading firms redesign roles for human-agent work.